Access is divided by job when an Amazon S3 bucket serves as customer-owned storage in the Enterprise Frontier Safeguards beta: Anthropic uses seven IAM roles, and a role permits just one kind of work. You can tell them apart by how the name ends, which is `ingest`, `read`, `maintenance`, `media-erasure`, `verify`, `transcripts` or `review`. The full name joins `anthropic-efs-`, a 20-character value unique to that setup called `RoleDigest`, and the ending, giving `anthropic-efs-<RoleDigest>-<ending>`.